To draw a marker on the file you uploaded at the spot Claude identified, you need that spot in the file's own pixels. If the Claude API downsized the image, Claude's raw numbers belong to the smaller version. Convert them to fractions of the resized width and height first, then scale each fraction by the matching side of your upload. That multiplication of relative coordinates by the original dimensions places the point on the original image, shown here in Python for a page 1075 pixels wide and 1520 tall.

```python
original_width, original_height = 1075, 1520
rel_x, rel_y = 462 / 924, 653.5 / 1307  # standard-tier resized size is 924x1307
point = (rel_x * original_width, rel_y * original_height)
```